On launch morning at an insurance software vendor, the mobile developers could open Claude Code, but nobody had decided which files or commands it should reach. Leila, the Claude Enterprise admin, had told the platform lead only the night before. The backend group is next.

In Claude Enterprise, each surface (a place where members use Claude) is granted through the organization's roles. Claude Code takes the same grant: on for the organization, then attached to the roles of the groups that use it. It also carries a boundary configuration in Claude Code managed settings, which the platform lead owns and which covers the files, commands and network destinations it can reach.

For any group getting Claude Code, the admin should involve the platform lead at the same time as the grant. Leila schedules both together for the backend group, so that the boundaries are ready when access is.